The founder of a small tutoring business has little programming experience and would like AI to build her whole scheduling app. Her question is whether anyone is working toward making such a project trustworthy.

Semgrep, a cybersecurity company that uses Claude in Amazon Bedrock for many of its AI-assisted features, has stated that as a goal. Bence Nagy, Staff Engineer at Semgrep, put it this way: "We want to create a world where you can build an entire project with AI and be confident it's secure and functional."

Nagy's words describe an aim, and he gave them in connection with Semgrep's open-source Model Context Protocol (MCP) tool. That tool enables AI assistants like Claude to call Semgrep and scan the code they generate for vulnerabilities before delivering it.